An office coordinator at a roofing and remodeling company fields calls all day. One customer wants an existing job looked up, and the next needs a new project opened. He wonders whether an assistant connected to the company's estimating system has tools for both requests.

The Verisk XactRestore plugin, which connects Claude to Verisk's XactRestore, has five tools for jobs and projects. Three are named for jobs and their options: SearchRemodRestorationRoofingJobs, GetRemodRestorationRoofingJobDetails and GetRemodRestorationRoofingOptionDetails. Two are named for projects: SearchRemodRestorationProjects and CreateRemodRestorationProject. Going by the names, the job search and job details tools match the first caller's request, and CreateRemodRestorationProject matches the second. It is the only one of the five whose name starts with Create; the other four start with Search or Get.